Appending `{ role: "system", content: ... }` to `messages` is how the Claude API takes operator instructions that arrive mid-conversation, such as mode switches or injected state. The entry carries operator authority, and because the top-level `system` stays unedited, the cached prefix is preserved. Support is model-gated: a model without it returns a 400 error, `role 'system' is not supported on this model`. In the TypeScript SDK the array looks like this.

```typescript
messages: [
  ...history,
  { role: "user", content: userMessage },
  { role: "system", content: "Review mode enabled - list problems only." },
],
```